# Self-test: replacing an MCP tunnel connect token in Claude Enterprise

A connect token is the credential that an MCP tunnel's tunnel client reads when it starts. These questions cover a planned replacement. A leaked token has its own response procedure.

**1. A Docker Compose switch runs a second tunnel client on the new token, and that client fails. Is the install offline?**

No. The original tunnel client is still serving. If it restarts, though, it reads `data/connect-token`, and the switch has already put the new token in that file.

**2. The check on the second client printed `at capacity`. What corrects that?**

After removing the second client, follow the guidance titled "The tunnel is at capacity". Two tunnel clients run side by side for a short time during the switch, which requires the tunnel to be under its tunnel client limit.

**3. The cause is corrected. Can you go straight to starting another second client?**

No. The retry begins at **Store the new token**, the step that writes the new token to `data/connect-token`. The second client is started after that.

**4. Every install now uses the new token. Who revokes the old one, and how do they tell it apart?**

An Owner or Primary Owner does it in claude.ai, from the tunnel's page under **Organization settings > Tunnels**. They match the token's partial **Token** value, open that token's three-dot menu and select **Revoke**.

**5. A week after revocation, a Helm change goes wrong, and the last known good revision sets `tunnel.connectTokenSecret` to the old Secret. Should you roll back to it?**

No. Once the old token is revoked, a revision that names an old Secret is not a rollback target.